A product manager named Tomás is asked by his director why their engineers sit in the same open source calls as engineers from competing firms, and why those calls come with rules about competition. He needs a short explanation of both points.

The Antitrust Policy of the Model Context Protocol (MCP) project supplies it. The policy describes the goal of the open source project as developing a universal standard for model-to-world interactions, which includes enabling LLMs and agents to connect with and use external data sources and tools. It calls this mission pro-competitive. The policy itself exists to avoid antitrust risks while that mission is carried out. Tomás can tell his director that the shared work is on a universal standard, and that the policy is there to keep this work clear of antitrust risk.